A Kotlin developer at a field-services firm is asked to record technicians' Zoom video sessions from their Android phones. He wants to know how to get the frames, and whether he should.

The Raw Recording guide in the Zoom plugin, a partner-built Claude plugin in Anthropic's knowledge-work-plugins repository, shows the method. He calls `setDelegate` on a `ZoomVideoSDKVideoCanvas`, passing a `ZoomVideoSDKRawDataPipeDelegate` whose `onRawDataFrameReceived` receives YUV frames as `ZoomVideoSDKVideoRawData`:

```kotlin
val canvas = ZoomVideoSDKVideoCanvas(context)
canvas.setDelegate(object : ZoomVideoSDKRawDataPipeDelegate {
    override fun onRawDataFrameReceived(rawData: ZoomVideoSDKVideoRawData) {
        // Process YUV frame
        // Note: Performance-intensive on mobile
    }
})
```

On whether he should, the guide is cautious. Android carries the same battery and performance concerns as iOS, and the guide suggests considering cloud recording instead for mobile apps.